Someone running a board-game rules assistant notices that the first question about a rulebook costs more than plain input would, while follow-up questions cost less, and suspects a billing bug. This pattern is how prompt caching on the Claude API is priced. The three counters on `response.usage` in the TypeScript SDK carry three different rates. Tokens in `cache_creation_input_tokens` were written to the cache and cost about 1.25x. Tokens in `input_tokens` were not cached and cost full price. Tokens in `cache_read_input_tokens` were served from the cache and cost a fraction of full price.

That fraction differs by model, so a cost estimate has to take the read rate as a per-model value and not as one constant:

```typescript
const u = response.usage;
console.log("written, ~1.25x:", u.cache_creation_input_tokens);
console.log("read, model-specific fraction:", u.cache_read_input_tokens);
console.log("uncached, full price:", u.input_tokens);
```